A developer writing test cases for a customer-managed encryption key outage needs more than one failure status. The first is `400`, which the Claude Enterprise Plugins API sends with `cmek_key_network_blocked` or `cmek_key_disabled`. A second status can appear on any affected request: a read, a list, an archive download, a plugin or version create, a change of the served version, or a delete. Reads and lists are included even though they normally succeed without the key. That second status is `503`.